Venue managers on a wedding booking platform asked for shorter contract recaps, so the developer told Claude to stay under fifty words. The new recaps are brief, but one dropped the cancellation deadline. The earlier ones were nearly as long as the contracts.

Two success criteria for legal summarization with Claude apply together here. Factual correctness means the summary accurately represents the document's facts, legal concepts and key points. Conciseness means the document is condensed to its essential points without losing important details. A recap that omits a cancellation deadline is short, yet it fails conciseness as defined, and a tidy recap with the wrong deposit amount fails factual correctness.

The developer drops the word cap, lists the details that must appear (date, deposit, cancellation terms, vendor rules) and has reviewers score each recap on both criteria.